**Syntax for the employment-legal investigation summary command?**

In the Employment Counsel plugin (`employment-legal`) from Anthropic's claude-for-legal repository, the `investigation-summary` skill takes two arguments: the matter name first, then the audience. The audience is one of `hr`, `leadership` or `outside-counsel`, and the last value is written with a hyphen. The three forms look like this, with `[matter name]` standing in for the name of your matter:

```
/employment-legal:investigation-summary [matter name] hr
```

```
/employment-legal:investigation-summary [matter name] leadership
```

```
/employment-legal:investigation-summary [matter name] outside-counsel
```

Each form drafts a summary of the privileged investigation memo for the audience that you named.